**Are Safety Notices something separate from Safety Cases, access-wise? I can't tell how EFS groups these items.**

They belong to one group. Enterprise Frontier Safeguards (EFS, in beta) uses "Safety Correspondence" as the collective name for Safety Cases, Safety Notices, and your own Safety Case Responses. The category is readable by both your team and Anthropic, and it never contains prompts or responses. Your bucket isn't the only place it exists, either. No matter where your Safety Cases are delivered, Anthropic also keeps a record of Safety Correspondence that authorized Anthropic personnel can read. That record likewise has no prompts or responses in it.